A developer who wants to see agents run by Anthropic working inside an actual product can start from finished sample apps. In this setup Anthropic hosts the agent, sessions live on the server, tools run in a sandbox, and the developer's app consumes an event stream; that is how the quickstarts' README describes Claude Managed Agents. The apps that join this service to real product surfaces, each complete and runnable, are the Managed Agents quickstarts, kept under `managed-agents/` in the claude-quickstarts repository on GitHub.